**When two documents disagree about the same graph entity**

Pooling every mention of an entity into one request means the model may read statements that conflict with each other. The tie-breaker chosen in the Claude Cookbook's Python guide to knowledge graph construction is specificity: of the competing claims, the most specific one goes into the profile. `claude-sonnet-5-5`, which writes the profiles, gets this direction as the phrase "resolving any contradictions by preferring the most specific claim", written into the entity summarization template named `SUMMARIZE_PROMPT`.